When a pushed authorization request (PAR) is refused in the Claude Platform OAuth beta, check whether your HTTP client attached an HTTP Basic `Authorization` header. The PAR endpoint can turn away a request that has one, and `auth.claude.com` does not read credentials from it in any case. Appending credentials to the URL is no fix, because query-string credentials are rejected. Move them into the `POST` body, formatted as JSON or as `application/x-www-form-urlencoded`, and set `Content-Type` to name the format you used.